A product manager has two ordinary tickets sitting in the backlog, a mislabeled field and a request to rework how exports are generated. Neither is an incident, and she wonders whether the AI teammate in the team's Slack can take them.

In Anthropic's AI-native SDLC playbook (August 21, 2026), Claude Tag, which makes Claude a channel member under its own identity, picks up more than incidents. She can tag Claude on a ticket over MCP or ask in the channel, and Claude triages the work the same way it triages an incident. A small, well-bounded fix, like the mislabeled field, arrives as a PR through the review gate. Anything larger, like the export rework, is written up as `intent.md`, the structured document that starts Stage 1: Plan. The playbook says that at this point the loop starts feeding itself.